**Skill scanning's character changes can break a skill**

Skill scanning in Claude Desktop on third-party (3P) changes characters in the text files of skills and plugins that get **Pass** or **Caution**, for example by converting Windows line endings and replacing curly quotes. These edits can break the skill or plugin. Examples at risk include one with a Windows batch file, one with a signed or hashed file, and one that refers to a file name containing a curly quote. Administrators have no way to exempt a skill or plugin from the changes.